The founder of a two-person newsletter business wants Claude to answer questions in her channels about who is subscribed and what they were billed. The quickest route, she thinks, is to copy the main secret key that her checkout code already uses.

For the Stripe connector in Claude Tag, that is the wrong key. The credential should be a Stripe restricted key with read-only resource permissions, not the account's full secret key. Read-only suits her goal, since she wants lookups about billing and subscriptions.

She creates the restricted key in Stripe, following Stripe's guide at `https://docs.stripe.com/keys`. Then she goes to **Organization settings > Claude Tag > Claude's connectors**, clicks **Add**, selects **Stripe**, and pastes the key into **Claude's secret key**. Despite its label, that field accepts a restricted key. She can also consider connecting Stripe test mode first.